https://code.claude.com/docs/en/settings is the address of the complete documentation on all available managed settings for Claude Code, Anthropic's agentic coding tool for the terminal. The README of the `examples/settings` folder in the anthropics/claude-code repository points readers to this page under the heading "Full Documentation," after presenting its example settings files.